The overview page generated by the `launch-your-agent` skill, a Claude Code skill for building agents on Claude Managed Agents, is describe-only but styled as a live schema. That decision is recorded in the CLAUDE.md project file of the anthropics/launch-your-agent repository. Its design is a warm-light schematic whose nodes run trigger → worker-in-environment → output and grading. A run-log lane and a version rail are also part of the layout. CLAUDE.md chooses this schematic form over doc cards.